# Worked example: a test run that takes longer than ten minutes

Dana uses Claude Code v2.1.331 with Code Mode on. Code Mode is experimental, and in it Claude writes JavaScript that makes the tool calls. She started her session in `acceptEdits` mode and asks Claude to run a slow test suite.

Claude waits for the code, which means it answers only once the code is done and the code stops after ten minutes. Dana spends two minutes at a tool's permission prompt. In Manual and `acceptEdits` modes that time doesn't count toward the ten minutes, although before v2.1.328 it did.

She realizes the suite won't finish in time and presses `Esc`, the key that stops code while Claude is responding or waiting. Work that the code launched can outlive it, so she runs `/tasks` to look for subagents, shell commands, and MCP calls. One shell command is still running, and she selects it and presses `x`.

Her session first started in neither auto nor `bypassPermissions` mode, so she needs a fresh one to get background code. On v2.1.331 or later, resuming the old session can leave Claude waiting. Auto mode is available to her, so she exits and runs this with Code Mode on:

```bash
claude --permission-mode auto
```

Later she switches modes in that new session and finds Claude waiting again. Because this session began in auto mode, she presses `Shift+Tab` until she is back in it. Had that failed, the next step was to exit and run `claude --continue --permission-mode auto` with Code Mode on.

To end a background run after Claude has finished responding, she runs `/tasks`, selects the task, and presses `x`.